**Q: My Salesforce record has an `AccountId` field, but what I really want in my SOQL results is the account's name. Is there a way to reach through to it? Does it work differently for custom fields?**

Use a parent relationship, written as a dot path. For a standard lookup field, drop the `Id` suffix and add the field you want, so `AccountId` becomes `Account.Name`:

```
SELECT Id, Account.Name FROM Opportunity
```

Custom lookups follow another rule: replace `__c` with `__r`, so `Parent__c` becomes `Parent__r.Name`.

According to the Salesforce API reference in the salesforce plugin of Anthropic's claude-tag-plugins repository, these dot paths can go up to 5 levels deep.